An operations engineer is retiring an old build server on Friday. Developers reach it from Claude Desktop over SSH, and she has been messaging each of them to disconnect.

The managed setting `sshHostAllowlist`, the list of SSH hosts that are allowed, can do the disconnecting for her. Claude Desktop v19.28495.1 (2026-12-15, also covering 19.28495.0) changed it so that removing a host also closes open connections to it and ends the work running there. The same release took the setting out of beta with its default unchanged.

She deletes the build server's entry from `sshHostAllowlist`. Because that ends running work as well as connections, she first announces the time of the change so that developers can finish what they have going on that host.